**`stop_reason: "tool_use"` hands execution to your code**

For a tool you define in a Claude API request's `tools` array, such as `create_calendar_event`, a `stop_reason` of `tool_use` means Claude is waiting for the result. Running the tool is your program's task. A real system would call its calendar API at this point, whereas Anthropic's Python tutorial hardcodes the outcome to stay self-contained:

```python
result = {"event_id": "evt_123", "status": "created"}
```

Your code then returns that result to Claude in a `tool_result` block.